**Apart from search and workflows, what everyday document chores can Claude handle once PaperOffice is connected?**

Three further groups of tasks appear in the PaperOffice plugin's listing in the Claude marketplace. The first is file handling: Claude can redact personal data, translate, convert, merge and compress PDFs. The second is reporting, where Claude gets overviews of document volumes, due dates, finances and audit findings. The third is checking data, since Claude can validate VAT IDs, addresses, email addresses and phone numbers. A question such as "Which supplier invoices are due this month?", one of PaperOffice's sample prompts, touches on due dates.